The head of HR at a logistics firm is not a programmer. His week goes to policy documents, headcount spreadsheets, slide decks for leadership, and tasks that jump between several tools. He wonders whether an AI training session would be pitched at engineers and leave him behind.

Anthropic's Virtual Claude Workshop, presented with Tenex, is aimed at people in his position. Its intended audience is business leaders whose days run through documents, spreadsheets, decks and workflows that cross multiple tools, and the functions it names are Finance, Operations, Marketing, HR, Legal and Sales. HR is on that list. The workshop's stated focus covers three things: the product, the people who build it, and the work that attendees do every week. His recurring documents and spreadsheets are therefore the kind of material the 1.5-hour session is built around.